Tickets that sit unrouted for a long stretch, and then get handled together, can point to the schedule of the code that fetches them. Some Claude ticket routers retrieve the latest tickets at scheduled times and route them only at the moment of retrieval. With too few retrievals, such a router might be overly slow. The design is called pull-based integration, and the setting responsible is a pull frequency that is too low.